**We spent a whole Claude Code session fixing a nasty bug, and nothing new showed up in auto memory. Is it broken?**

Probably not. Auto memory, the set of notes Claude writes for itself in Claude Code, deliberately skips anything Claude can derive from the codebase. Debugging fixes fall into that group, along with architecture and file paths. Anything your `CLAUDE.md` files already say is skipped too.

A session that ends with no new note is normal, because Claude doesn't save something every time. It decides what is worth remembering by whether the information would be useful in a future conversation. Your working preferences, a correction you gave, or a deadline that the code doesn't reveal are the kinds of thing it records.